**Where `model`, `system_` and `tools` live in Ruby Managed Agents code**

The model, the system prompt and the tool list of a Claude Managed Agents agent belong to the agent object. Ruby code supplies them as `model`, `system_` and `tools` at agent creation:

```ruby
agent = client.beta.agents.create(
  name: "Coding Assistant",
  model: :"claude-opus-5-6",
  system_: "You are a helpful coding assistant.",
  tools: [
    {
      type: "agent_toolset_20260401",
      default_config: {permission_policy: {type: "auto"}},
      configs: [
        {name: "web_fetch", enabled: false},
        {name: "web_search", enabled: false}
      ]
    }
  ]
)
```

If one session needs different values, they can be overridden for that single session by passing `agent` in its `agent_with_overrides` form.